**Our Entra Conditional Access policy demands a compliant device. Can the MCP connector sign-in in Claude Desktop on 3P meet that, or is it browser-only?**

It isn't browser-only. For a remote server in `managedMcpServers` with "Bring your own client" OAuth, `oauth.authFlow` picks how Entra sign-in runs for that server. It accepts two values: `browser`, which opens the system browser and is the default, and `broker`, which uses the operating system's identity broker.

Choose `broker` for your case. It can satisfy Conditional Access policies that require a compliant or managed device, or token protection. The broker needs `tenantId`, `clientId` and `scope`, an Entra-registered device, Company Portal on macOS, and the broker redirect URIs in the app registration. Only commercial and GCC tenants work with it. Where no broker is available, as on Linux, sign-in uses the system browser.